**Stdio and Streamable HTTP compared in the Managed Agents MCP server**

Whichever client connects, the `mcp-server-typescript` quickstart in Anthropic's claude-quickstarts repository presents the same nine MCP (Model Context Protocol) tools, registered in `src/tools.ts`. Alongside `wait_for_idle`, there are eight that map 1:1 onto Claude Managed Agents endpoints: `list_agents`, `get_agent`, `create_session`, `send_message`, `interrupt`, `get_session`, `list_events` and `archive_session`. The transport is what differs, and a user picks one of the two.

| | stdio | Streamable HTTP |
|---|---|---|
| File | `src/server.ts` | `src/server-http.ts` |
| Clients | Claude Desktop, Claude Code | claude.ai |
| How it is reached | Spawned as a subprocess | Over the network |
| Where it runs | Locally | At a public URL |

On the stdio side, Claude Code needs a single command:

```bash
claude mcp add managed-agents -- bun --env-file="$PWD/.env" run "$PWD/src/server.ts"
```

On the HTTP side, the deployed server is added in claude.ai under Settings → Connectors → Add custom connector. The URL is `https://<your-deploy>/mcp`, and authentication is a Bearer token holding the value of `MANAGED_AGENTS_MCP_TOKEN`. Who may do this depends on the organization. According to the quickstart, Team and Enterprise organizations typically reserve adding a connector by URL for org admins. The admin supplies the URL and token once in org settings, after which each member finds the connector in their list and can enable it.

The HTTP transport is also not tied to Bun's server. `WebStandardStreamableHTTPServerTransport` is fetch-native, so the quickstart can run on Cloudflare Workers once `process.env` is replaced by `env` and `Bun.serve` by `export default { fetch }`.